**Text-only results versus HTML cards from the Claude Cookbook research agent**

Code that processes a research answer programmatically needs just the text, whereas a person working in a Jupyter notebook can view the answer as a styled HTML card. The Claude Cookbook's Python module `research_agent/agent.py`, built on the Claude Agent SDK, supports both outcomes in its `send_query()` function. The card appears unless told otherwise, and the text-only result has to be requested. One parameter makes the choice: `display_result=True`, the default, renders the card, and `display_result=False` returns the text alone.